# Questions and answers: using a Claude Agent SDK reference `SessionStore` (TypeScript)

**How do I install one of the S3, Redis or Postgres adapters?**
A `SessionStore` keeps session transcripts in a backend, and these reference implementations are copied, not installed from npm. Copy the directory you need (the adapter is `src/{Backend}SessionStore.ts`), install its backend client, and pass the store in `options`. They sit under `examples/` so that heavyweight optional dependencies stay out of the SDK package, and they are not maintained as production code.

```typescript
import Redis from 'ioredis'
import { query } from '@anthropic-ai/claude-agent-sdk'
import { RedisSessionStore } from './RedisSessionStore.js'

const store = new RedisSessionStore({
  client: new Redis({ host: 'localhost', port: 6379 }),
  prefix: 'transcripts',
})

for await (const message of query({
  prompt: 'Hello!',
  options: { sessionStore: store },
})) {
  if (message.type === 'result' && message.subtype === 'success') {
    console.log(message.result)
  }
}
```

**Can I try Redis before copying anything?**
Yes. In `examples/session-stores/redis`, run `npm install` or `bun install`, then `npm test`, which needs no server. After `docker run -d -p 6379:6379 redis:7-alpine`, set `SESSION_STORE_REDIS_URL=redis://localhost:6379/0` for `npm run test:live` or `npm run demo`. The demo, a `query()` and resume round-trip, also requires `ANTHROPIC_API_KEY`. S3 and Postgres work alike.

**Do the adapters implement `listSessionSummaries`?**
None of the three does. They still pass the conformance suite, where checks for unimplemented optional methods pass without testing anything.

**Will the SDK remove old sessions from my store?**
Only if you call `deleteSession()` and the store implements `delete()`. Retention through a TTL, lifecycle policies or scheduled cleanup, matched to your compliance requirements, is your job. The CLI's `cleanupPeriodDays` setting independently sweeps local-disk transcripts under `CLAUDE_CONFIG_DIR`.